A Python function that does a tool's work for Claude, such as looking up the weather at a job site, can simply return a string. That return type fits what the Messages API accepts when tool output is sent back. The output travels in a `tool_result` block, and two forms are allowed for that block's `content`: a string, or a list of content blocks.